`setup.skip` must not be `true` when you replace the setup-created certificate authority (CA) of a Claude Enterprise MCP tunnel on Helm. Two more conditions apply in `values.yaml`, or in the Application on Argo CD: `tunnel.domain` is set, and `certificates` has only `setupTokenSecret`, which names the `tunnel-setup` Secret. On Docker Compose, the `setup` service and `.env` must match the reference deployment, apart from your own values, any forward proxy lines and any `COMPOSE_PROJECT_NAME` line. Correct any value that differs before deleting the CA.